# Troubleshooting: a teardown job hangs waiting for a confirmation webhook

**Setting.** A pipeline removes Claude Managed Agents resources after a demo and waits for a webhook (beta) to confirm each step.

**It stalls after archiving an environment.** The environment was probably archived on an earlier attempt, and re-archiving emits nothing. Deleting it does send `environment.deleted`, even from the archived state. Other silent operations can stall a job the same way: an environment update that changes no field, an agent update that publishes no new version (no `agent.updated`), and anything involving an environment's work items.

**It stalls waiting for `deployment.archived`.** Check how the agent was removed. Archiving an agent archives its deployment and triggers the event. Deleting the agent behaves differently: a scheduled deployment is archived only when its next scheduled run comes around, and a deployment without a schedule is not archived automatically at all. Archive such deployments directly.

**It receives more vault events than it expected.** A vault stores credentials, and removal cascades to them. Archiving sends `vault.archived` and a `vault_credential.archived` for every credential inside. Deleting sends `vault.deleted` and a `vault_credential.deleted` for each one. A `vault_credential.refresh_failed` event has another meaning: an `mcp_oauth` credential could not be refreshed, owing to an invalid refresh token or an irrecoverable OAuth server error.

**It gets the event but keeps retrying a lookup.** The handler is trying to fetch something that no longer exists. After `vault.deleted`, `vault_credential.deleted`, `environment.deleted`, `deployment.deleted`, `agent.deleted` or `session.deleted`, there is no object to retrieve. Accept the event itself as final and mark the step complete.